To catch the eye of a reader scanning the page, one part of S&P Global's IB/M&A tear sheet swaps the usual `#D6E4F0` table header for white bold text on the Accent fill `#2E75B6`. That part is M&A Activity, and no other table changes header color. Elsewhere, the tear-sheet skill in the anthropics/financial-services repository assigns the heaviest visual weight to Business Overview and Segment Breakdown, and, if room allows, spaces the Business Relationships groups 6pt apart with complete descriptors.